Eight ordered steps take a request for leads all the way to enrollment in an Apollo.io outreach sequence: (1) parse the input, (2) find the sequence, (3) get the email account, (4) find matching people, (5) enrich and create contacts, (6) add them to the sequence, (7) confirm enrollment and (8) offer next actions. This procedure is the one laid out in `sequence-load`, a skill of the partner-built Apollo plugin in anthropics/knowledge-work-plugins.